**I keep seeing "storefront" and "portal" in the ACME Travel demo of anthropics/commerce-agents. What does each side actually do?**

They are the two web surfaces of the example, one for the traveler and one for the supplier. On the storefront, the shopping agent quotes searches made for specific dates, lays a trip out day by day, and books the nights that were planned. The merchant portal shows the supplier a weekly occupancy calendar and lets the merchant agent stage rate moves for a date window. A staged move is a proposed change that has not gone live; it appears on a preview card, and it is applied from that card. Both surfaces work over the same catalog of stays, flights and experiences.